**Q: AWS customer, EFS, their bucket. What do I collect from them?**

Collect three details for a customer-held Amazon S3 bucket with Enterprise Frontier Safeguards (EFS) on Claude Platform: a new bucket name, the bucket's region, and the customer's AWS account ID. In the Admin API request, these become `bucket_name`, `region` and `account_id` inside the `aws` `provider_config`. Send the customer two things before they pick the region: the list of supported AWS regions, and the check for an AWS organization policy that blocks Anthropic. The name must be for a new bucket, which the customer creates and your organization registers.